A reply from the Claude API can hold more than text, so a Rust program has two ways to read it. For the text alone, call `message.text()`. For anything else, iterate over `&message.content` and handle each kind of block, ending with a catch-all arm:

```rust
let message = client.messages().create(params).await?;
for block in &message.content {
    match block {
        ContentBlock::Text(block) => println!("{}", block.text),
        ContentBlock::Thinking(block) => println!("Thinking: {}", block.thinking),
        _ => {}
    }
}
```

The variants matched here, `Text` and `Thinking`, belong to `ContentBlock` in the Anthropic Rust SDK (beta).